**Keeping the catalog and ground rules attached over time**

An "Ask the Company" agent, which answers engineers' questions across internal systems, evolves after its first setup. Its service catalog and ground rules should stay with it through those changes. In Claude Cowork, the step that keeps them attached is to take the folder holding the agent's reference files, for example `Platform / ask-company`, and create a project from it.